**Forum answer: "My `for event in stream:` loop finished without an exception. Is the agent done?"**

Not necessarily. In Claude Managed Agents, the SSE (server-sent events) stream for a session can close with no error while the turn is still in progress, and it can also fail outright. The end of the iterator therefore says nothing about the agent. What marks the end of a turn is a status event, and your Python client should reopen the stream until it has read one.

Two event types matter. `session.status_terminated` is always final. `session.status_idle` is final only when `event.stop_reason.type` differs from `"requires_action"`, because that value means the session has paused for something from you, such as a tool confirmation.

One way to keep the distinction visible is to have each connection report whether it saw the ending:

```python
def read_once(client, session) -> bool:
    with client.beta.sessions.events.stream(session_id=session.id) as stream:
        for event in stream:
            if event.type == "session.status_terminated":
                return True
            if event.type == "session.status_idle":
                if event.stop_reason.type != "requires_action":
                    return True
            ...  # handle messages and tool calls
    return False  # closed early: reconnect
```

A `False` result, or an exception from the stream, is a reason to connect again. Keep in mind that a stream delivers only the events that occur after it opens, and that `client.beta.sessions.events.list(session_id=session.id)` lists the session's events.

`read_once` uses the standalone style of `client.beta.sessions.events.stream`, where the `with` block does nothing but iterate. The other style, stream-first, is for starting a turn: call `client.beta.sessions.events.send(...)` with the `user.message` inside the `with` block, before the first iteration, so that the stream is already live when the agent begins to respond. These methods are under the SDK's `client.beta` namespace.